# Writing chat notifications for connector events in Claude Enterprise

A notifier that posts Activity Feed events to a team channel should say only what each activity supports. Connector requests produce three activities in the Compliance API's feed, and each one needs careful wording.

**`admin_request_created` with `request_type` `enable_connector`.** A member asked for a connector in claude.ai. The actor is that member, but the connector isn't named.

- Unsupported: "Priya asked for the calendar connector."
- Supported: "Priya asked for a connector."

To find the connector, turn to the Admin API's Connectors API. `GET /v1/organizations/connector_requests` returns an entry for every connector current members asked for, and `GET /v1/organizations/connector_requests/{directory_connector_id}/requesters` returns an entry for each time a current member asked. This API is a Claude Enterprise beta, requires `anthropic-beta: ce-connectors-2026-09-16`, and is closed to organizations with HIPAA readiness enabled.

**`admin_connector_request_resolved`.** It appears when an Enterprise Admin API key approves a request, or when a key or an owner denies one. Blocks use the same activity without any marker. Removing a block on its own records `decision` `approved` with `resolved_count` `0`, so posting "Request approved" for every `approved` decision would announce approvals that never happened.

- For a count above zero: "A key approved a connector request for N waiting members."
- For a count of zero: "No waiting members were answered; this is how a block removal is recorded."

**`mcp_server_created`.** A connector was added, through a key's approval or by an owner in claude.ai. Subscribe to it, because an owner approves a request by adding the connector, and that normally records only this activity. A notifier listening solely for `admin_connector_request_resolved` can miss owner approvals.

- Supported: "A connector was added."